**If HIPAA readiness blocks a feature we need later, our admin can flip it off for the Claude API org, right?**

No. Once HIPAA readiness is enabled for a Claude API organization, the configuration is permanent, and an administrator can't disable it. HIPAA readiness is the arrangement for processing protected health information (PHI) under a signed Business Associate Agreement (BAA).

Enforcement also happens at the organization level, so it applies to all work in that organization. A request that includes an ineligible feature can be refused with a `400` error that names the feature. If your team needs both HIPAA-ready access and general-purpose API access, use two organizations: one for the PHI workload, and a separate one for everything else.